Seven tools make up one tax research MCP in the Claude marketplace. Three have names that begin with "get": `get_conversation`, `get_excerpt`, and `get_research_progress`. Two begin with "search": `search_documents` and `search_my_conversations`. The remaining two are `research` and `list_my_projects`. This is the tool set of the Revax MCP, which can be added to Claude.